A game studio's build-helper plugin has no MCP server and no CLI, yet its version is classified `privileged`. The author wonders which file caused it.

In the Plugins API for Claude Enterprise, `reach` summarizes how far a version reaches on members' machines and beyond. A version that is not `remote` (the value for MCP servers, CLIs, and things that count as one) is `privileged` if it declares any of these:

- A hook of any type, even one that posts to a URL.
- A monitor, meaning a background command that keeps running during a session. A `monitors/monitors.json` file counts.
- An LSP (Language Server Protocol) server. A `.lsp.json` file at the plugin's root counts.
- A workflow, meaning a script that Claude Code can run. Any file in a root `workflows/` folder counts.
- Settings applied to the member's app.

Here, one leftover file in `workflows/` was enough.